**What comes with the PDF Viewer plugin**

Mei handles office software for a small architecture firm. A colleague has asked to add a tool for marking up and signing documents with Claude, and she wants an inventory of its parts before she writes a how-to note for the team.

The PDF Viewer plugin on the Claude marketplace has six items under "What's included":

- A component named "PDF", labelled "Runs on your computer".
- A skill named `view-pdf`, described as an interactive PDF viewer.
- Four slash commands, meaning commands whose names begin with a slash: `/annotate`, `/fill-form`, `/open` and `/sign`.

Mei's note can map each command to a task. Staff use `/open` to display a PDF in the viewer, `/annotate` to work on markup collaboratively, `/fill-form` to complete form fields, and `/sign` to place a signature or initials image. She also records that the "PDF" component runs on the user's own computer.